**Getting 400, 404 and 413 from Managed Agents. What does each mean?**

*My first integration has hit all three today, and I'm not sure what to fix.*

Each status from Claude Managed Agents (beta) endpoints points to a different problem, and the JSON error body names it in the inner `error.type` field.

A 400 with `invalid_request_error` means the request was malformed or lacked required parameters, so review the body you sent. A 404 with `not_found_error` says the requested resource doesn't exist, which makes the resource ID the thing to check. A 413 with `request_too_large` appears when the request body exceeds the maximum allowed size, and the fix is to send a smaller body.